**Q: We run the Claude apps gateway. I was about to add `inferenceGatewayAutoModeServerChecks` with `false` to the `desktop` block so Claude Desktop skips the provider's review. Any gotchas?**

Leave the key out. The Claude apps gateway, the gateway server included with Claude Code, doesn't start if a `desktop` block holds `inferenceGatewayAutoModeServerChecks`. Putting a copy of the key in a device's managed profile isn't a workaround, because it has no effect there.

**Server-side Auto mode checks** can't be turned off with this gateway. The devices that it configures follow the default, so their sessions ask the model provider to review Claude's actions. The available control is `autoModeEnabled`: `false` in a policy's `desktop` block turns Auto mode off, although in Claude Desktop 19.28495.1 or later, Claude tab sessions in **Manual** mode still ask for the review.